**Sessions on our self-hosted runner work fine for about half an hour, then everything fails with `401 authentication_error`. We start Claude Code in the background from our wrapper. Related?**

It matches a known failure in Claude Code self-hosted environments (public beta, Team and Enterprise plans). Backgrounding the child Claude Code process with a bare `&` severs its stdin, which is the channel the runner uses to deliver token rotations. The session looks healthy while the initial OAuth token is valid, roughly 30 minutes. After it expires, every API call that uses the token fails with `401 authentication_error`. The simple fix is ending the wrapper script with `exec "$CLAUDE_RUNNER_CLAUDE_BIN" "$@"`. If you must background the child, save stdin on file descriptor 9 and re-attach it explicitly.